Using Claude as a grader of LLM output takes two inputs: the output to grade and a detailed rubric, which is the set of criteria that the output must meet. Claude is told to evaluate the output against the rubric's criteria and to return a simple judgment of correct or incorrect. This method comes from a reference answer in the evaluation set of the July 2024 Claude Cookbook guide "Retrieval augmented generation".